**Reporting lost work after a crash in Claude Managed Agents**

A client process dies halfway through a custom tool and its result is gone. Under async tools, answer that recorded call with an error stating that the outcome is unknown; if the result is available, send it instead. Consult your own record before starting any call, since answered ones also appear among past events and in-memory tracking of handled IDs is empty after a restart. The latest idle is not enough, because calls can wait during `running`; use the event history. A Python reply:

```python
{
    "type": "user.custom_tool_result",
    "custom_tool_use_id": call.id,
    "content": [{"type": "text", "text": "Outcome unknown: the work was lost."}],
    "is_error": True,
}
```